Felix, a data engineer supporting a Claude for Government organization owner, receives the top users CSV file from the Analytics page. It stops at 100 rows, the organization has far more people, and he would rather have a nightly script pull the numbers than wait for manual downloads.

The top users file lists the same users as the **Top users** table on screen, up to 100, and adds each user's ID and account status to the columns shown there. Downloading it again will not extend the list. To list more than the top 100 users, there are two routes: the **Breakdown** tab, which is in beta and lists every member with usage when grouped by **Member**, or the Analytics API. For the nightly job, the Analytics API is the way to read usage and estimated cost from a script.